Claude Sonnet 5.5 handles the versions of the computer use tool differently by platform. On the Claude API and Google Cloud it accepts only the computer toolset, `computer_toolset_20260801`, and a request with `computer_20251124` gets a 400. On Amazon Bedrock, `computer_20251124` remains accepted. The version `computer_20250124` is not accepted for Claude Sonnet 5.5 on any platform.